A Claude Code session sometimes goes down the wrong path, and the simplest fix is to return to an earlier point in it. The rewind/checkpoint menu handles that rollback, and the keyboard route to it is pressing Esc two times in a row. Stopping after the first press gives you the interrupt action, which halts Claude's response so that you can type. If the double press behaves differently in your terminal or IDE, press `?` in the session to see the shortcuts for that environment.